A product manager drafting a roadmap needs a realistic example of how long it took another company to ship AI file generation to paying customers.

Anthropic's Box case study gives one. Using the Claude Skills API instead of building document generation in-house, Box went from concept to customer-facing document creation in weeks, about a month in total. The case study says this saved months of development time and that the timeline would not have been possible building from scratch, since Box's team had estimated the in-house path at months of engineering work. The speed came from Anthropic's pre-built skills for PowerPoint, Excel, Word and PDF, which handled the generation itself. The time that did not go into infrastructure went into making the Box Agent, Box's AI agent, actively useful inside the enterprise.